**Can I tell whether two plugin security scans looked at the same files?**

*We're reviewing admin overrides in Anthropic's Compliance API activity feed and want to know if the plugin's content was identical between two events.*

Compare `content_hash` inside the `scan` snapshot of each `claude_plugin_security_scan_override_updated` activity, the event logged when an administrator allows a plugin version despite its scan verdict or that allowance is revoked. The hash is a fingerprint of the scanned files, so matching values mean both scans covered the same content.

The field is optional and can be null: either the scan had not completed, or it was recorded before fingerprints were kept. The whole `scan` object can also be null, when the version had no scan or the scan's result could not be read. In those cases there is no fingerprint to compare.